`npx promptfoo@latest view` is the command that displays the results of the Promptfoo evaluation in the Text-to-SQL with Claude cookbook, part of Anthropic's claude-cookbooks repository. It is used after the evaluation itself has been run from the cookbook's `evaluation` directory with the `eval` command.

```
npx promptfoo@latest eval -c promptfooconfig.yaml --output ../data/results.csv
npx promptfoo@latest view
```